Project instructions in Claude Code are stored in either `./CLAUDE.md` or `./.claude/CLAUDE.md`. The file is shared with team members through version control and should apply to anyone working on the project. Suitable contents are build and test commands, coding standards, architectural decisions, naming conventions and common workflows. Because the whole team receives it, keep it focused on project-level standards and leave personal preferences out.